**Prerequisites for feature-dev?**

There are three, according to the README of the Feature Development Plugin (feature-dev) in Anthropic's `claude-plugins-official` repository. Claude Code must be installed. The project must be a Git repository, which the README says is needed for code review. The project must also have an existing codebase.

That last requirement comes from how the `/feature-dev` workflow is built: it assumes there is existing code to learn from. In Phase 2, for example, `code-explorer` agents look for similar features and map the architecture, and the implementation in Phase 5 follows the patterns discovered there.